Writing a digest page into Notion requires a route to Notion, and Field monitor, a Claude Managed Agents quickstart, uses an MCP server reached by URL for that. The address is `https://mcp.notion.com/mcp`. In the agent definition it is registered as a `url`-type item of `mcp_servers` and called `notion`. A toolset of type `mcp_toolset` then names that server through its `mcp_server_name` key.

```yaml
mcp_servers:
  - name: notion
    type: url
    url: https://mcp.notion.com/mcp
tools:
  - type: agent_toolset_20260401
  - type: mcp_toolset
    mcp_server_name: notion
```